**The `hook skipped` line that names `command.run`**

A `hook skipped` line naming `command.run` explains why a Claude Code mod's command got no answer even though the module already has a `command.run` hook for that command. Claude Code writes such a line when the hook throws, exceeds its time limit, or returns a result of the wrong shape, and the reason follows `hook skipped:`. A mod test that runs the command fails with that same reason.